A supervising attorney oversees two practice areas and wants more hands-on help for students in one, and more independent drafting in the other. The `client-letter` skill, which drafts routine client correspondence in the legal-clinic plugin of Anthropic's anthropics/claude-for-legal repository, runs a pedagogy check that allows this. It tells Claude to read the supervisor guide for the practice area:

```
~/.claude/plugins/config/claude-for-legal/legal-clinic/guides/<practice-area>.md
```

Claude checks that guide's `pedagogy_posture` setting, which can be `guide`, `assist` or `teach` and controls how much of the letter Claude writes versus the student. Because the guide is per practice area, each area can carry its own posture. If the attorney never writes a guide for an area, the skill uses `guide`. If a guide exists but sets no posture, the skill also uses `guide`.